**Self-test: availability of interleaved thinking on Claude Platform**

Interleaved thinking is Claude's reasoning between tool calls. Decide whether each statement is true or false, then read the answer.

**1. A Managed Agents developer must opt in to it.**
False. Managed Agents sets adaptive thinking, which includes interleaved thinking, so it is always on.

**2. It is stable on Microsoft Foundry.**
True. It is also stable on the Claude API, Amazon Bedrock, Amazon Bedrock (bedrock-runtime), Claude Platform on AWS, and Claude Models on Google Cloud, whether Anthropic managed or Google managed. Question 3 gives the exception.

**3. Claude Opus 4.5 interleaves without a beta on Amazon Bedrock.**
False. Whatever the platform, Claude Opus 4.5 (`claude-opus-4-5-20251101`) and Claude Haiku 4.5 (`claude-haiku-4-5-20251001`) interleave only with the deprecated extended thinking plus the beta. The beta header is `interleaved-thinking-2025-05-14`.

**4. Every supported Haiku model carries that condition.**
False. `claude-haiku-5-5` is supported, and the condition names only the two 4.5 models.

**5. Support is limited to models numbered 5 and above.**
False. `claude-opus-4-8`, `claude-opus-4-7`, `claude-opus-4-6` and `claude-sonnet-4-6` are supported, as are the two 4.5 models under their condition. The remaining supported IDs are `claude-opus-5-6`, `claude-opus-5-5`, `claude-opus-5`, `claude-sonnet-5-6`, `claude-sonnet-5-5`, `claude-sonnet-5`, `claude-haiku-5-5`, `claude-fable-5-2`, `claude-fable-5-1`, `claude-fable-5`, `claude-mythos-5-2`, `claude-mythos-5-1`, `claude-mythos-5` and `claude-mythos-preview`.

**6. Zero data retention (ZDR) eligibility comes with no caveat.**
False. The feature is ZDR eligible, but Covered Models are subject to restrictions.